**Q: I have five vacuum listings open on five different stores and I'm losing track. Can any Claude product pull these together for me?**

Claude in Chrome, the Claude browser extension available to all paid plan subscribers, does this. It reads the specs from the product pages you have open in browser tabs, normalizes them into consistent columns, and builds a comparison table in a Google Doc. You then read one table instead of switching between tabs. It works for laptops, TVs, vacuums or whatever else you are comparing. Log into Google Docs first, then ask something like: "Look at each product page I have open, pull out the specs, and put them in a Google Doc so I can compare them side by side."